**Finding every rule that still expects the HTTP address**

A service that blocks callers by their provider's `http://` address won't block them after the address changes, and nothing warns you. So when you switch an issuer to HTTPS for self-hosted Claude Managed Agents (needed when upgrading from 0.17.0 or earlier), each rule matching the issuer's URL must gain the HTTPS version. Go through four spots:

- Grants and rules in your own authorization service
- Agent-token rules on the `actor_iss` claim
- Header rules where the value comes from `from: creator_issuer`
- Rules on `principal.issuer` in short-lived token callback requests